Public service work has four Claude connectors associated with it: Free Law Project, Courtroom5, Descrybe and Boardwise. Everyday productivity and collaboration has five, namely Asana, Google Workspace, Microsoft 365, SharePoint and Slack. Harvey, Legora, LawVu and SolveAI fall into the group for legal AI assistants, skills and expert network. These groupings come from Anthropic's guide to Claude for the legal industry, which counts them among the connectors most relevant to legal organizations.